**Reviewing Claude Code's work before it happens**

There are two different moments at which you might want a say in a Claude Code task. You might want to see the overall approach up front, with Claude exploring first and proposing how it will proceed before any work starts. The permission mode for that is Plan. Alternatively, you might want to be asked ahead of file edits and shell commands as they come up. That behavior comes from the permission mode called Manual.